A `server_tool_use` or `mcp_tool_use` block without a matching result block is a waiting server tool call in a Claude Messages API `tool_use` response. No flag or other marker identifies it. Once a server tool (one that the API runs) has executed, a result block such as `web_search_tool_result` appears, and its `tool_use_id` field repeats the `id` of the call. This block is waiting if no result refers to its `id`:

```json
{
  "type": "server_tool_use",
  "id": "srvtoolu_01HxbWnMRmbWyMfUtJKC45rA",
  "name": "web_search",
  "input": { "query": "example article" }
}
```